Among the uses given for Base44, an app-building platform in the Claude Marketplace, is CRM (customer relationship management) and pipeline management. A team builds a sales pipeline that maps to how it actually works. The Base44 listing says reps then track deals, log activity and see forecasts in one place, without adapting to a generic template.